While editing a survey article, a mathematician meets the claim that a new conjecture is "strictly stronger" than an old one because it concerns a smaller family of sets. Before letting the sentence stand, he wants to be sure that the comparison points the right way.

The `verifier_patterns.md` file in the math-olympiad plugin, from anthropics/claude-plugins-official, gives a check named Pattern 58, "Quantifier direction on domain size". Before anyone claims that one statement is "strictly stronger" than another because its domain is smaller, the verifier checks whether the quantifier is ∀ (for all) or ∃ (there exists).

The way to run it is to say the statement out loud with the quantifier explicit. Shrinking the domain under ∀ drops requirements, and shrinking it under ∃ drops witnesses, so only one of the two directions is "harder."